The QuickDesign skill's narrative-arc reference names three connected layers that keep a multi-segment commercial coherent. First is the reference image, which locks identity, wardrobe, location aesthetic and lighting feel. Second is the `--reference-audio` flag, which locks the voice character across segments. Third is the narrative arc, the planned 3-beat storyline that gives the cuts their meaning. QuickDesign is a service for generating AI images and videos, driven from a command-line interface, and the skill lives in the anthropics/claude-plugins-community GitHub repository.